# Scheduling prompts with `CronCreate` and `CronDelete`

The TypeScript Agent SDK includes a built-in tool, `CronCreate`, that schedules a prompt to run later. Its input has two required strings and two optional Booleans:

```typescript
type CronCreateInput = {
  cron: string;
  prompt: string;
  recurring?: boolean;
  durable?: boolean;
};
```

The `cron` string is a 5-field cron schedule, and it is read in local time. The `prompt` string is what runs when the schedule matches. A job that should run a single time sets `recurring` to `false`, which makes it fire once at the next match.

```typescript
const reminder = {
  cron: "30 14 * * *",
  prompt: "Check whether the build finished",
  recurring: false,
};
```

## How long a job lives

By default a job is session-scoped, meaning that it belongs to the session that created it. A durable job is one persisted to `.claude/scheduled_tasks.json` so that it survives restarts, and `durable: true` asks for that treatment.

The request is not a guarantee, because durable scheduling isn't available in every session. Where it is missing, Claude Code still accepts `durable: true` and creates the job as session-only. A successful call therefore doesn't prove that the job was saved. The output carries its own `durable` field, and that value reports whether persistence happened.

## Deleting a job

`CronCreate` returns an ID for the job. The `CronDelete` tool takes that ID as its only input and deletes the scheduled job:

```typescript
type CronDeleteInput = {
  id: string;
};
```